**My photos went through fine ten at a time. With thirty in one Claude API call I get an `invalid_request_error` about "many-image requests". What changed?**

You crossed a threshold. Once a single Claude API request contains more than 20 images, a stricter per-image dimension limit applies to every image in that request, in place of the usual 8000x8000 px maximum. Images over it are rejected with an `invalid_request_error` whose message references "many-image requests" and states the current limit in pixels.

There are two ways to stay under the limit on all platforms. Resize each image so that neither its width nor its height exceeds 3,000 px, or keep the request to 20 or fewer image and document blocks. Your thirty photos could be resized, or split into two requests of fifteen.